**Q: What do I need in hand before matching a transaction to an invoice in TRES? All I have is a number from an email, and honestly I can't tell if it's an invoice or a bill.**

That number is enough to start. The `tres-invoice-bill-matching` skill in the TRES Finance plugin for Claude Code requires at least one of two inputs, and it accepts both together. One is a transaction hash, the best case because it pins the match immediately. The other is an invoice or bill identifier, either the numeric internal ID or the human-facing `invoiceNumber` or `billNumber`. When you are unsure whether your identifier is an invoice or a bill, the skill accepts it and tries both lookups.